**"Claude is out of date on your device"**

"Claude is out of date on your device" appears when the computer you picked to run a Claude Code project thread doesn't have the required Claude Code v2.1.302 or later. Update Claude Code on that computer, or update the desktop app if the app is what connects the folder. Then ask Claude to run the task again. Threads are the sessions a project starts for its tasks, and Projects are in public beta on Pro, Max, Ultra, Team, and Enterprise plans.